Noor founded a growth agency with no single sign-on. She has listed the tools she wants Claude to sign her staff in to automatically: Semrush, Apollo.io, Granola and Canva.

The feature to use is Claude-issued auth, a beta identity source within Enterprise-managed auth on Team and Enterprise plans. Claude signs in current members of the organization without an identity provider, but this works only with connectors whose provider supports it.

The beta includes Amplitude, Apollo.io, Atlassian, Datadog, Dropbox, Figma, Granola, HubSpot, Linear, Mixpanel, Notion, PagerDuty, Semrush and Supabase. Semrush, Apollo.io and Granola are therefore candidates, while Canva is not on the beta list. Noor sets up each supported connector once under Organization settings > Connectors, and she should check each provider's setup guide, because some have their own requirements, such as SSO on their side.